**Button objects for `sendMessageWithButtons`**

`sendMessageWithButtons`, a helper in the Zoom plugin's Team Chat chatbot example (anthropics/knowledge-work-plugins), accepts buttons as objects with `text`, `value` and `style` fields. The bot's `demo` command uses three styles: `Primary`, `Default` and `Danger`. When a user clicks, the click handler receives the button's `value` as `actionItem.value`.

```javascript
await sendMessageWithButtons(toJid, accountId, {
  title: 'Demo Buttons',
  message: 'Click a button below:',
  buttons: [
    { text: 'Option A', value: 'option_a', style: 'Primary' },
    { text: 'Option B', value: 'option_b', style: 'Default' },
    { text: 'Cancel', value: 'cancel', style: 'Danger' }
  ]
});
```